An Owner in a Claude Enterprise organization loses the access built into the Owner role when their role is switched to "Custom." The person should therefore already be in the right group before the switch is made. That group is one assigned to a custom role with Owner access, the beta permission that provides all the admin permissions of an Owner. It reaches no one unless they are both set to "Custom" and a member of such a group.